Display size, a tool `name` and a beta header can all be left out when Claude Opus 5.5 is given computer use, because its declaration consists of a type alone. Claude Haiku 5.5 needs the same type: on Google Cloud and the Claude API it answers the `computer_20250124` tool with a 400. The entry to place in the `tools` array for either model is `computer_toolset_20260801`.

```json
{"type": "computer_toolset_20260801"}
```